**Q: With MCP sessions gone, what's the scope for request `id` uniqueness? And isn't that just JSON-RPC's rule anyway?**

SEP-2567 (created 2026-03-11) re-scopes it to outstanding requests. The earlier Model Context Protocol rule said an `id` "MUST NOT have been previously used by the requestor within the same session." The new rule is that a sender MUST NOT issue a request whose `id` matches that of another request it has sent and not yet received a response for. That is sufficient for matching responses to requests under every transport. The TypeScript and Python SDKs already satisfy it with a monotonically increasing counter per client object. It is not JSON-RPC's rule: JSON-RPC 2.0 imposes no uniqueness requirement and only requires the receiver to echo the `id`, so the constraint remains MCP-level.